**Q: If I log in to another company's app with my Claude account, does my plan's usage come with me?**

No. Anthropic states that signing in with Claude is for account creation and login only, and that it doesn't include Claude credits or usage from a Claude plan. Sign in with Claude, announced as a beta on December 16, 2026, lets you use your Claude account to sign up for or sign in to supported plugins, and developers can also offer it on the login page of their own app or website. It handles making the account and logging you in. Your Claude plan's usage and any Claude credits are not part of it.